Opening on a key statistic, putting a number on the financial impact and giving a timeline are the three things each thesis pillar has to do within its 200-300 words. Between three and five such pillars make up a section of 800 to 1,200 words in total. That section is the Investment Thesis in the report specified by Task 5 of the initiating-coverage skill, part of the equity-research plugin in anthropics/financial-services.